**A click fails with more desktop actions queued behind it**

Picture a turn containing a click, then some typing, then a key press, where the click fails. The typing and the key press don't run, but each still receives an answer. With the beta computer toolset in the Claude Python or TypeScript SDK, the tool runner supplies those answers. If you manage the agentic loop yourself, the job is yours, and the wording isn't free-form, nor is it the wording used for skipped browser calls. Send precisely `Not executed: an earlier computer action in this turn failed.`